**My PHP code never passes a thinking option, so Claude Opus 5 shouldn't be thinking at all, right? That's how it worked on Opus 4.8.**

That rule held for Claude Opus 4.8 and Claude Opus 4.7, where leaving out `thinking:` meant no thinking. Claude Opus 5 reverses the default. A request made through the Anthropic PHP SDK with no `thinking:` argument runs adaptive thinking, the mode in which the model decides when and how much to reason. On Claude Opus 5, omitting the argument and sending this line are equivalent:

```php
thinking: ['type' => 'adaptive'],
```

Code carried over unchanged from Opus 4.8 or 4.7 therefore has thinking on once it targets Claude Opus 5.